**`axt-verify` exited `1`. Can my scheduler just retry like it does for flaky network calls?**

Don't handle it as a transient error. For the Access Transparency transparency log (beta), exit status `1` is a verification failure and counts as a security finding. Keep the state file and the output, and report it to your Anthropic account representative or Anthropic support.

One cause should be ruled out first. If every new event fails because its inclusion proof does not reproduce the signed root hash, check whether your release rebuilds the log's newest leaf version, the format in which events are committed.

Exit status `0` means nothing failed. Not-logged events (served without an index) are only reported, and so are pending events (not yet covered by a checkpoint) in `axt-verify run`.